No browser exists on the remote development box where a student builds a chess-commentary generator, and he wonders how a terminal there could ever complete a web sign-in to Claude.

The `ant` CLI signs in with one command, `ant auth login`. Normally it opens a browser-based OAuth flow against the Claude Console and stores the credentials that result. For a remote host, or any other environment without a local browser, the `--no-browser` flag changes the procedure:

```bash
ant auth login --no-browser
```

Instead of opening a browser, the CLI prints the authorize URL. He follows that URL, gets a code in return, and pastes the code back into the terminal.

The flag still involves a person, so it remains an interactive sign-in. If the generator later runs unattended in CI, on a server or in a container, Workload Identity Federation is the option for that workload.